If you take longer breaks while working in Claude Code and want the prompt cache still warm when you return, the one-hour lifetime does that. It has a price: every cache write is billed by the API at a higher rate than under the five-minute lifetime. You select it with the value `"1h"`, as opposed to `"5m"`, in `promptCacheTtl` for the main conversation or `subagentPromptCacheTtl` for other requests (v2.1.242 or later). Leave the two keys unset, as they start out, and requests use their default lifetime.